Read and Write Apple Notes, an extension described as letting Claude work with the macOS Notes app, relies on macOS automation features and needs the user's explicit permission, according to its Claude marketplace listing. The exact wording is: "It uses macOS automation features to interact with the Messages app and requires your explicit permission through macOS security prompts before accessing Messages or Contacts." That sentence names the Messages app and Contacts, not Notes, even though the rest of the listing presents the extension as working with the Notes app.